Glob patterns in the Windows filesystem settings of Anthropic Sandbox Runtime (srt) are expanded to concrete paths at `initialize()` time, so a matching path that appears later is not covered. A pattern is walked from the literal directory it starts with, and that can be a drive root or the root of a share:

```
C:\Users*\.ssh\*
\\server\share\*.pem
```

A `**` right below such a root lists the whole volume. Directory targets are supported too, and their access control entries (ACEs) inherit to the whole subtree.